# Code Review: Trusting a File ID from the Browser (Claude Files API, Python)

The change under review builds a Messages API content block from a field in an end user's web request:

```python
block = {
    "type": "document",
    "source": {"type": "file", "file_id": request_body["file_id"]},
}
```

**Blocking issue.** `request_body` is end-user input, and a Claude Files API `file_id` must never come from end users or any other untrusted source. Uploaded files are scoped to the workspace. They are not tied to an end user, a conversation or a session, and any API key with access to the workspace can reach every file in it. A user who submits someone else's ID would therefore read content that the other person uploaded.

**Requested fix.** Treat file IDs as server-side references, and let the application keep the mapping between users and files. Record the ID at upload time. Below, `client` is the Python SDK client, and `files_by_user` and `current_user` belong to the application.

```python
uploaded = client.files.upload(
    file=("document.pdf", open("/path/to/document.pdf", "rb"), "application/pdf"),
)
files_by_user[current_user] = uploaded.id

block = {
    "type": "document",
    "source": {"type": "file", "file_id": files_by_user[current_user]},
}
```

The upload call takes a tuple of filename, binary file object and MIME type, and `uploaded.id` holds the identifier to store.

**Second comment.** Check which workspace this service uploads to. The Default Workspace can be used by every service account and by every user whose organization role allows API access, on top of whatever workspaces they were added to. If these files have to stay apart from others, give them their own workspace and access them only with keys scoped to it.